**Still prompted for a read after allowing `Read`?**

You added `Read` to your allow list, or a PreToolUse hook returns `"allow"`, yet Claude Code keeps asking before it reads a file like `/net/fileserver/notes.txt` or `\\server\share\file`. Switching to auto mode doesn't hand the decision to the classifier either: the question still comes to you. This is how Claude Code behaves from v2.1.292 onward when the file sits on a path that can reach another computer. What you are seeing is the network-path permission prompt, which those three settings don't remove.